**Show the text, store everything**

What a user sees and what the history keeps are different things in a Python chat built on threshold compaction (Claude API beta). The function below returns only the first text block for display, yet saves the full content list. A summary written at the 100,000-token trigger arrives as a `compaction` block, and it reaches the next request because the code appends all of `response.content`.

```python
def chat(user_message: str) -> str:
    messages.append({"role": "user", "content": user_message})
    response = client.beta.messages.create(
        betas=["compact-2026-01-12"],
        model="claude-opus-5-6",
        max_tokens=16000,
        messages=messages,
        context_management={
            "edits": [
                {
                    "type": "compact_20260112",
                    "trigger": {"type": "input_tokens", "value": 100000},
                }
            ]
        },
    )
    messages.append({"role": "assistant", "content": response.content})
    return next((block.text for block in response.content if block.type == "text"), "")
```